An organization in Claude Enterprise is the boundary drawn around a company's members, groups, settings, and data. The term refers to that boundary inside Claude, which is a different thing from the company that employs the people. Each contract a company signs with Anthropic creates at least one organization, so a company holding two separate contracts has at least two.